**How do I upgrade Claude Code on shared storage without crashing people on other machines?**

*Our npm install sits on a share that several hosts use. Can I run `npm install -g` over it like usual?*

Avoid that. An in-place upgrade with `npm install -g` deletes the previous Claude Code binary. On storage shared across machines, the deleted file is the one that sessions on the other hosts are still running, and since a session reads its executable as it works, those sessions crash. Give every version a directory of its own instead: install the new release alongside the old ones, then move users to it. Also set `DISABLE_UPDATES`, so that an auto-update on one machine doesn't perform the same in-place upgrade.